A small team led by Bashir writes a throwaway script every time someone alters a tool in their Python MCP (Model Context Protocol) server. When no one has time for a script, they plug the server into the full product and poke around, and bugs surface late.

The MCP Inspector can stand in for both habits. Included in the Python MCP SDK and used through a browser, it starts with `mcp dev mcp_server.py` once the Python environment is active and Node.js 22.19 or later is installed. With it, Bashir's developers can iterate quickly on tool implementations, try edge cases and error conditions, verify how tools interact and manage state, and debug issues in real time. The feedback is immediate, which helps the team catch problems early in development.